"No webhooks received" is one of the common issues in the Zoom plugin's Team Chat webhook guide (anthropics/knowledge-work-plugins). It describes a chatbot server that gets no events from Zoom at all. The guide names a wrong endpoint URL as the cause. The endpoint URL, called the Bot Endpoint URL, is the address configured in Zoom Marketplace to which Zoom posts events, and the fix is to verify that the URL entered there matches the server.